**Is update permission enough to unpause an agent?**

*My understanding of self-hosted Claude Managed Agents is that if you can edit an agent, you can always pause and resume it. I'm writing that into our runbook. Correct?*

It needs one exception. Anyone who can update an agent can pause and resume it, but who did the pausing matters. If risk detection (the feature that reviews sessions and flags risky ones) paused the agent, only an administrator can resume it. The same holds when an administrator paused it. For the runbook: a teammate with update access can resume an agent that a non-administrator paused, and an agent paused by risk detection or by an administrator has to be escalated to an administrator.